Which version of your own agent handled part of a job? In Claude Managed Agents (beta), read the `agent` field on the thread: it contains `id` and `version` for a listed subagent, and equally for a listed agent that a workflow run (the server's execution of an agent-written program) put to work. For workflows, the listing happens in `multiagent`, under `workflows`, in `predefined_agents`, which is `PredefinedAgents` in the C# and Go SDKs and `predefinedAgents` in the Java and PHP SDKs.